# Decision guide for administrators: controlling and observing Claude Code

Team and enterprise administrators gained several controls in Claude Code versions 2.1.84 to 2.1.86. Each need below maps to one of them.

**You want certain plugins kept out of use.** Block them through organization policy in `managed-settings.json`. As of version 2.1.85 (March 26, 2026), plugins blocked this way could no longer be installed or enabled, and marketplace views stopped listing them.

**You want to name the channel plugins that are permitted.** Use `allowedChannelPlugins`, a managed setting added in version 2.1.84 (March 26, 2026) so that team and enterprise admins could define a channel plugin allowlist.

**You want tool parameters in your telemetry.** Version 2.1.85 placed the `tool_parameters` field of OpenTelemetry `tool_result` events behind an environment variable. Set it to include the field:

```bash
export OTEL_LOG_TOOL_DETAILS=1
```

**You want your proxy to group traffic by session.** Read the `X-Claude-Code-Session-Id` header, which version 2.1.86 (March 27, 2026) added to API requests. It lets a proxy aggregate requests by session without parsing the request body.

**You want to investigate timeouts.** Look at `x-client-request-id`, a header that version 2.1.84 added to API requests for debugging timeouts.

The two headers serve different jobs and arrived in different releases. The session header is the one for aggregation and needs 2.1.86, while the client request header is the one for timeout debugging and was already present in 2.1.84. Running `claude --version` on a developer's machine shows which of these controls that installation includes.